# Five Tools or Five Hundred: Two Layouts for the `tools` Array

Preserved thinking on the Claude API (Claude Fable 5.2, Claude Mythos 5.2, Claude Fable 5.1, Claude Mythos 5.1, Opus 5.5+, Sonnet 5.5+, Claude Haiku 5.5) ties each `thinking` block to the tool set that was sent when it was produced. The size and timing of your tool set decide how to lay it out. A deferred tool is one marked `defer_loading: true`.

| | Small fixed set | Large catalogue, or tools that connect later |
|---|---|---|
| First request | The complete `tools` array | Only the tools enabled so far |
| Tool not ready yet | Present, with `defer_loading: true` | Absent from `tools` |
| Later requests | Replay the array as stored, no entry edited | Append the new tool as deferred when it becomes available |
| Announcement of an appended tool | Nothing is appended | `tool_addition` block in an appended `role: "system"` message |

The right-hand column fits a catalogue that the model will mostly never touch, and late arrivals such as an MCP server, a plugin or a permission granted mid-session. Its `tool_addition` block requires the beta `mid-conversation-tool-changes-2026-07-01`. Growing the array this way is safe because the compared prefix excludes a deferred tool until something references it. A regular, non-deferred tool must never be appended mid-conversation.

Both layouts share a floor: if tools may be used at any point, the first request declares one or more non-deferred tools, since deferring everything can produce a 400.

The tool search tool overrides the left-hand column. Search can find and call a deferred tool, so when it is in the request, an unavailable tool stays out of `tools` altogether. On the turn it becomes usable, append it with `defer_loading: true` and a `tool_addition` block.